**Which Anthropic Java SDK version do I need for OpenTelemetry?**

*Our build already declares `anthropic-java` at an older version. What should it be for tracing, and what else goes in the build file?*

Update the Anthropic Java SDK to at least version 3.27.0, or add it at that version if it's missing. In Gradle:

```kotlin
implementation("com.anthropic:anthropic-java:3.27.0")
```

In Maven:

```xml
<dependency>
    <groupId>com.anthropic</groupId>
    <artifactId>anthropic-java</artifactId>
    <version>3.27.0</version>
</dependency>
```

If your application doesn't use the OpenTelemetry SDK yet, add two more dependencies: `io.opentelemetry:opentelemetry-sdk` and `io.opentelemetry:opentelemetry-exporter-logging`. The second one serves as the console exporter that prints spans. Take both at the latest version on Maven Central. An application that already uses the OpenTelemetry SDK only needs the Anthropic dependency at 3.27.0 or later.